`source.data` holds the encoded string when an image is sent to the Claude API as base64. It has two companions in the same object: `source.media_type` declares the image format, for example `"image/png"`, and `source.type` is set to `"base64"`. The TypeScript below fills in all three for a file read from disk.

```typescript
import fs from "fs";

const imageData = fs.readFileSync("image.png").toString("base64");

const imageBlock = {
  type: "image",
  source: { type: "base64", media_type: "image/png", data: imageData },
};
```